Claude for Manufacturing, Anthropic's plugin for manufacturers, does not operate equipment. For that purpose, Anthropic said on November 12, 2026 that it was developing the Model Hardware Standard. The Model Hardware Standard is a research preview that gives programmable equipment a standard way to describe its measurements, settings and safety limits.